**Q: Is it fine to leave `prefix_mismatch_behavior` at its default in production? I assumed a default is the same everywhere.**

It isn't the same everywhere: defaults differ by Claude model and by surface. The field governs what happens when the preserved-thinking prefix check finds that the conversation before a replayed `thinking` block was changed. Left unset, it can mean the check is only recorded, as `thinking_mismatch_allowed`, and a later request can get a 400 instead. Set the value explicitly in production, then monitor either the `input_transformations` entries in responses or the 400s. Those entries need the beta `thinking-binding-controls-2026-08-01`; without it the response has no `input_transformations` and drops are silent.